Uplift is one of three modernization types named in Anthropic's guide "How to prepare for AI-driven code modernization projects"; the other two are transform and reimagine, and the desired end state determines which one applies. An uplift is a same-stack version bump, such as C++11 to C++20. The guide says to choose it when the stack is fine but the version has fallen behind, as with end-of-life runtimes, unpatched security issues or dependencies that can no longer be upgraded. Its target, meaning the end state, is a runtime version and package set.